Internal use or customer use is a choice that Anthropic's Verification Portal can present when an applicant links a cloud account. It arises inside the application for Enterprise Frontier Safeguards (EFS, in beta), which a company that uses Claude through a vendor starts from that vendor's link. The answer isn't always simple to revise: changing it later can take a support request. Through a vendor, approval covers only the company's internal use.